Elena's travel-booking MCP server uses Okta for logins. Testing it as a Claude connector, she sees a `404` at `/.well-known/oauth-authorization-server` and starts planning a hand-written copy of that document.

She may not need it. For authorization server metadata, Claude tries `/.well-known/oauth-authorization-server` (RFC 8414) first, then falls back to `/.well-known/openid-configuration` (OpenID Connect Discovery 1.0). Only one has to answer, so a `404` on one is expected if the other returns `200`. Most hosted identity providers, including Auth0, Okta, Microsoft Entra, Keycloak, and Supabase Auth, only serve `/.well-known/openid-configuration`.

Elena should request the fallback from a public network, replacing the example hostname with her authorization server's issuer host, since it differs from her MCP server's host:

```bash
curl -i https://your-server.example.com/.well-known/openid-configuration
```

A `200` there means the earlier `404` is not the problem.